A Code session that Claude Desktop on 3P opens over SSH needs a launcher whenever the local AWS folder sits outside the user's home folder. When the folder is inside the home folder, the session finds its AWS files in the matching folder under the user's home on the host. The folder in question is the one configured as "AWS config directory", the managed-configuration key `inferenceBedrockAwsDir`.